For a non-administrator who is the only user of a Mac, Claude Desktop updates can be made to install with no request for an administrator's credentials, provided that the user has signed in to Claude for Government. The fix may need repeating: if macOS starts asking again, IT redoes the same deployment. It doesn't stop the prompt for everyone on a Mac shared by several people. What IT deploys, using the procedure for Macs with standard user accounts, is the `.pkg` of Claude Desktop version 7.37095.0 or later.